Custom tools stood in for the built-in tools of Claude Managed Agents throughout Anthropic's October 2026 subagent coding benchmark. Every agent had two, a shell and a file editor, and the evaluation ran them inside a sandbox belonging to each attempt. Calls to these tools went through an extra check that was part of the evaluation's safety setup, and the reported costs omit it. Counting the check, Claude Opus 5.5 with Claude Haiku 5.5 subagents and the delegation prompt saved 27% (interval 25% to 30%) over Claude Opus 5.5 alone at `medium`, not 32%.